**Grading a plot that nobody has seen**

A Claude-powered app that reads a PDF and generates a plot cannot be fairly reviewed from a score alone, because the person approving the grading has to look at both files first. The same holds for input images, generated HTML or SVG, and any file the model wrote. In the `/claude-api build-eval` workflow, someone using the lite version of `report.html` is handed the file paths separately. The full viewer shows the files in its Transcripts tab, provided they were placed in the `attachments` slots.